# Thirteen, twelve, ten, six: four model lists that nest

Mid-conversation system messages are `{"role": "system"}` entries placed inside the Messages API's `messages` array, so that an instruction can arrive late without changing the cached prefix. Four of the platform lists for this feature fit inside one another, which makes them easy to derive by subtraction.

**Thirteen.** Claude Models on Google Cloud (Google managed) and Microsoft Foundry (hosted on Anthropic) have an identical list: Claude Fable 5.2, 5.1 and 5; Claude Mythos 5.2, 5.1 and 5; Claude Opus 5.6, 5.5, 5 and 4.8; Claude Sonnet 5.6 and 5.5; and Claude Haiku 5.5. On these two the feature is listed for the Messages API and not for Managed Agents.

**Twelve.** Remove Claude Mythos 5, and the result is the list for Amazon Bedrock (bedrock-runtime), where the feature works through InvokeModel only and not through Converse. Claude Mythos 5 stays absent from the two smaller lists as well.

**Ten.** Remove Claude Mythos 5.2 and Claude Mythos 5.1 to get Claude Platform on AWS. No Mythos model is left at this step.

**Six.** Remove Claude Opus 5.6 and the three Fable models (5.2, 5.1 and 5). What remains is the Messages API list for Microsoft Foundry (hosted on Azure): Claude Opus 5.5, Claude Opus 5, Claude Opus 4.8, Claude Sonnet 5.6, Claude Sonnet 5.5 and Claude Haiku 5.5.

Microsoft Foundry appears at both ends, with 13 models when hosted on Anthropic and six when hosted on Azure, so the hosting option decides which list applies. The offering named simply Amazon Bedrock has a separate list that is not part of this sequence.